Which prompts cost the most, how many tokens were used, how efficiently the cache performed, and how subagents and skills figured in Claude Code sessions are the questions one marketplace plugin sets out to cover. Its explorable HTML report spans tokens, cache efficiency, subagents, skills, and the most expensive prompts. That plugin, listed on claude.com, is Session Report.